The Claude Science desktop app for Windows isolates analysis code in a Windows AppContainer, which is the app isolation built into the operating system. The sandboxed processes run under the member's own account, and a sandbox launcher that ships inside the app starts them. Neither WSL (Windows Subsystem for Linux) nor Hyper-V is involved. These details concern the closed standalone app, whose access ended on December 16, 2026 (January 8, 2027 for Enterprise); Claude Science is now in Claude.